**Do I have to switch on Claude's memory myself, or is it already running? I'm on Pro at home, and my company uses Team.**

On your personal Pro account it's already running. Claude's memory is on by default for the Free, Pro, Max, and Ultra plans, and that default applies on the web, in Claude Desktop, and in Claude Mobile.

Your work account follows a different rule. On Team and Enterprise plans, owners control whether memory is available, so the individual-plan default doesn't carry over. If you can't find memory in your company's Team workspace, ask an owner of the organization whether they have made it available.